# Questions and answers: rotating a secret behind the self-hosted Agent Proxy

*What gets replaced in a rotation?*
The value stored on the proxy's side. The credential on claude.ai holds a secret reference such as `secret:example-api-token`, which names an entry in the proxy's secrets file, and the new token goes in the place that entry reads from.

*In what order do the steps go?*
Store the new value just as at setup, confirm the proxy is using it, and run the test request from a new session on one of your runners. Revoke the old token after that test passes, then test once more.

*How do I know the proxy has the new value?*
It depends on the entry's source.

| Source of the change | What to do before the first test |
|---|---|
| `file:` value | No restart; in a pod, check the file's time |
| `env:` value | Restart the proxy |
| Edited secrets file | Restart the proxy |
| Cloud secret manager value | Wait 5 minutes |

*Why check the file's time in Kubernetes?*
A pod sees the changed file only after a delay, sometimes longer than a minute. Run `ls -lL /etc/agent-proxy-secrets/example-api-token` in the proxy's container before you revoke the old token.

*How is an existing Kubernetes Secret updated?*
Start from the command that created it:

```bash
read -rs TOKEN && [ -n "$TOKEN" ] && printf 'Bearer %s' "$TOKEN" | kubectl --context '<context>' -n '<namespace>' create secret generic example-api-token --from-file=example-api-token=/dev/stdin; unset TOKEN
```

Insert `--dry-run=client -o yaml` at the end of the `kubectl create secret generic` part, and pipe the result to `kubectl replace -f -` using the identical context and namespace. The flags and the pipe must sit ahead of `; unset TOKEN`.